On Monday morning, a professor returns from a conference to a pile of unread student work in her housing clinic. She needs to know what is urgent and whether any student is struggling.

Her clinic chose the "formal review queue" supervision style in Anthropic's Claude for Law School Clinics plugin (legal-clinic), so she runs `/legal-clinic:supervisor-review-queue`. The "What's waiting" view of the supervisor-review-queue skill opens with the number of pending items and the age of the oldest in hours. A deadline-sensitive table follows, then a standard table, both with columns for ID, type, client, student, why flagged and waiting. A by-student breakdown closes the view so she can spot who is queueing a lot or might need a check-in.

When she reviews a single item, the skill shows its full content, why it was flagged, and the student's notes.